**Most of my prompts are trivial lookups. How close to zero thinking can I get on Claude Sonnet 5.6 through the API?**

The setting for minimal thinking is `low` effort. Effort is the only request parameter that controls how much Claude Sonnet 5.6 thinks, and in Python it goes in `output_config`:

```python
output_config={"effort": "low"}
```

At that level, Claude Sonnet 5.6 thinks less and can skip thinking altogether on simpler requests, which may suit your lookups. "Can skip" isn't a guarantee: the model still makes that decision, because its thinking is adaptive and can't be disabled.

There is a cost. Claude Sonnet 5.6 also checks its work less at `low`, so keep that in mind for the prompts in your mix that aren't trivial.